SEP-2640, titled "Skills Extension", is a Model Context Protocol (MCP) proposal of type Extensions Track with Final status. It was created on 2026-04-23 by Peter Alexander, Ola Hungerford, Sambhav Kothari and Aditya Kumar on behalf of the Skills Over MCP Working Group, and it describes how to serve Agent Skills over MCP. The proposal is kept as a historical record of the design as it was accepted. Protocol changes made after finalization do not appear in it, so the current MCP specification and its changelog hold the authoritative requirements.